**Settings layers (Claude Code)**

Settings layers are the hierarchy that Claude Code reads configuration from. From highest precedence to lowest, they are:

1. Managed policy, enforced org-wide by IT or DevOps
2. Settings passed with the `--settings` flag
3. Local settings at `.claude/settings.local.json`
4. Project settings at `.claude/settings.json`
5. User settings at `~/.claude/settings.json`

Most lists, such as `permissions.allow`, merge across files.